**Where a Linux Zoom Video SDK bot handles its events**

To react to events in a Zoom Video SDK session, such as joining, leaving, errors, users arriving, password prompts, role or name changes and incoming raw audio, a Linux bot implements callback methods on a subclass of `IZoomVideoSDKDelegate`. The session-join example in the Zoom plugin (anthropics/knowledge-work-plugins on GitHub) names that subclass `BotDelegate`. The class is declared in `BotDelegate.h`, and the callback bodies, most of which write a `printf` log line, live in `BotDelegate.cpp`.

```cpp
class BotDelegate : public IZoomVideoSDKDelegate {
```